**Q: I keep having these long planning chats with Claude, and then I copy everything over to Asana by hand so my team can see it. Is there something that closes that gap?**

The Asana interactive connector does that job. Anthropic announced it on January 26, 2026, as one of the tools that open directly inside a Claude conversation through MCP Apps, an extension to the Model Context Protocol. It turns chats into projects, tasks and timelines that your team can see and execute in Asana. You can also use it to build project timelines and to update them from within Claude, without switching tabs.